**What a successful Claude Tag Bundle Plugin update sends back**

After a successful request to replace a Claude Tag Bundle's Plugins, the Claude API answers with status 200 and a JSON body such as this one:

```json
{"bundle_id": "capp_011CZkZjLP1cWxj5EtMmdgbq", "plugin_ids": ["plugin_01JyHfbRkZvD1gW7oTqXc3Ne"], "type": "bundle_plugins"}
```

Here `bundle_id` names the Bundle and `plugin_ids` lists the Plugins it holds. This return value of the beta Update Bundle Plugins method is a `BetaClaudeTagBundlePlugins` object.